MoSCoW is a framework for categorizing requirements, and the write-spec skill in Anthropic's product-management plugin defines its four levels. Must have items are non-negotiable, since the feature is not viable without them. Should have items are important but not critical for launch and are high-priority fast follows. Could have items are desirable if time permits and will not delay delivery if cut. Won't have (this time) items are explicitly out of scope and may be revisited in future versions.